The **Shared chats** modal in Claude lists the title, date shared, and link for each chat a user has shared, so previously shared content can be reviewed and accessed in one place. If the user has no shared chat snapshots, it shows "No shared content found". Users on Free, Pro, Max, or Ultra plans open it from Settings > Privacy by clicking "Manage" next to **Shared chats** in the **Privacy settings** section.